A paying subscriber who wants to leave Claude entirely doesn't begin with the delete option. The subscription gets cancelled first, in Billing settings, and the person then waits out the remainder of the current subscription period. After it lapses, they permanently delete the account. This cancel, wait, then delete sequence applies to paid Claude accounts on a Pro or Max plan.